Checking inclusion proofs for all the Access Transparency events received from the Compliance API's Activity Feed confirms that those events sit in the log, but says nothing about committed entries the feed may not have listed. An organization on Claude Platform that needs the full set of committed events can read every leaf (log entry) straight from the beta transparency log. The resource holding them all is the log's entry bundles.